**Working out how long a code execution container can be reused**

Thirty days from creation is the lifetime of a container used by the Claude API code execution tool. An application that stores container IDs for later reuse should measure that window from when the container was created. The response's `container` object does hold a timestamp that looks relevant, but it is a rolling value with a shorter horizon and doesn't reflect the 30-day limit. The field in question is `expires_at`.